Lift closures at a ski resort get posted by several agents, yet the resort's MCP server sees the same stored key on every call and cannot tell them apart. Self-hosted Claude Managed Agents solves this with agent identity: the server signs a short-lived JWT naming the agent that is calling.

Once the issuer is set up and the receiver accepts the agent's tokens, the developer adds `auth` to the agent's `mcp_servers` entry:

```yaml
mcp_servers:
  - type: url
    name: tickets
    url: https://mcp-gateway.example.com/tickets
    auth:
      type: agent_token
      audience: https://mcp-gateway.example.com
```

Every tool listing and every tool call then gets a freshly signed token. It travels as `Authorization: Bearer <token>`, taking the place of a vault credential (a secret stored in a vault). Order matters here: if the agent starts sending tokens before the receiver accepts them, its calls can fail.